The hand-written loop in a warehouse inventory agent has exactly one recovery path: catch a 404 `thread_not_found`, then resend everything saved in `history`. That was written before the developer switched on strict tools. The agent uses a message thread (Messages API beta, header `message-threads-2026-08-12`), so the server holds the conversation and `history` is the local copy.

A loop that uses a schema or strict tools needs a second path. When output never matches its schema, the response ends with `stop_reason: "schema_enforcement_failed"`, or a stream delivers an `error` event. The API might not store that response.

React at that moment rather than waiting for a 404. Leave the failed response out of `history`, and start a new thread without it: send the remaining conversation with `system`, `tools` and `"thread": {"type": "create"}`, then continue from the `id` that the new request returns.